**Notification hook matchers and SDK hook timeouts in Claude Code**

Notification hook events in Claude Code gained matcher values in version 2.0.37, released on November 11, 2025. Custom timeouts for hooks were a separate change: version 2.0.41, dated November 14, 2025, added support for them in the SDK. The two hook improvements shipped three days apart, the first for Notification events and the second for SDK users.